Every slow report that Priya's client requests from a Model Context Protocol (MCP) server holds the connection open, even though the server's author says it can hand back a handle to check later. That handle comes from MCP Tasks, an extension needing opt-in from both sides, and servers never return a task to a client that hasn't declared support. Priya's client must list the extension in its per-request capabilities, inside `params._meta` of each request:

```jsonc
{
  "jsonrpc": "2.0",
  "id": 1,
  "method": "tools/call",
  "params": {
    // Other fields...
    "_meta": {
      // Other fields...
      "io.modelcontextprotocol/clientCapabilities": {
        "extensions": {
          "io.modelcontextprotocol/tasks": {},
        },
      },
    },
  },
}
```

The key is `io.modelcontextprotocol/tasks`, placed under `extensions` in `io.modelcontextprotocol/clientCapabilities`, with an empty object as its value.